Claude Cowork usage data is available through two channels: the admin dashboard in claude.ai and the Analytics API, which is limited to the Enterprise plan. Together they show how an organization is adopting and using Claude Cowork, from high-level active user trends down to which skills and connectors see the most use. Administrators should know these two channels before they define success metrics for a rollout.